An agent that refactors stylesheets for a web agency runs long, expensive sessions on Claude. Its developer blames the first paragraphs of the system prompt, which are full of procedure, and expects that deleting them will shrink the bill.

One measured case argues for testing before promising. A dated prompt opener there demanded forced plan files, a re-read after every edit, and the full test suite after every change. These rituals look as if they inflate turns, and an audit marked the opener as an obvious cost win. The cleaned version saved nothing. Per-run cost was bound by turn count and context growth, not by the opener's text.

The developer should run the cleaned prompt on his own eval with the model frozen, and compare tool rounds per case and cost per run before claiming savings.